A hobbyist installs the agent stack on a few machines in his garage. Every file applies, yet a test connection from an agent container to an outside website goes through.

The thing to check is the cluster's CNI, its networking plugin. In the Kubernetes tier of the Claude Agent SDK hosting cookbook, the egress lockdown depends on a `NetworkPolicy` that limits agent pods' outbound traffic to the egress proxy and DNS. That lockdown only works if the CNI enforces `NetworkPolicy`. On a CNI that ignores it, agent pods can reach the internet.

The cookbook names these as enforcing: Cilium, Calico, GKE Dataplane V2, and EKS with the VPC CNI policy add-on. kind's default CNI, kindnet, is one that doesn't enforce it, which is why the cookbook's `kind-quickstart.sh` installs Calico. He needs an enforcing CNI before the lockdown applies.